**Code conversations deleted earlier than the retention period allows**

In Claude Desktop on 3P, a Code conversation can be gone before the number of idle days in `codeSessionRetentionDays` has passed, or while that key is unset and the app itself deletes none. Claude Code has its own cleanup setting that can act sooner. Two places are worth checking: Claude Code's managed settings, and the user's own settings, where the value has this effect when it is below 2. The setting to look for in both is `cleanupPeriodDays`.